**`analytics.usage.list` and `analytics.cost.list` (Anthropic TypeScript SDK, beta)**

`client.beta.organization.analytics.usage.list({ ...params })` maps to GET /v1/organizations/analytics/usage and returns `BetaAnalyticsUsageItemsReportPageCursor`. `client.beta.organization.analytics.cost.list({ ...params })` maps to GET /v1/organizations/analytics/cost and returns `BetaAnalyticsCostItemsReportPageCursor`. These beta methods of the Anthropic TypeScript SDK are separate from `usageReport.list` and `costReport.list`, which use other paths and other return types.

```ts
client.beta.organization.analytics.usage.list({ ...params })
// -> BetaAnalyticsUsageItemsReportPageCursor
client.beta.organization.analytics.cost.list({ ...params })
// -> BetaAnalyticsCostItemsReportPageCursor
```